**Design Note: Scoping an MCP Client for a Claude Application**

**Which side to build.** Model Context Protocol (MCP) has servers, which provide functionality such as tools, and clients, through which application code reaches a server. Most real-world projects implement one or the other. An application that needs Claude to use a server's tools needs the client. The Claude Academy course "Introduction to Model Context Protocol" implements both, but only to demonstrate how they cooperate, so its layout is not the usual shape of a real project.

**Where the application calls the client.** There are two moments. The first is obtaining the list of available tools in order to send it to Claude. The second is executing a tool after Claude has requested it.

**What the client class exposes.** The course's custom Python class matches those moments with two essential functions:

- `list_tools()` gets all available tools from the MCP server.
- `call_tool()` executes a specific tool on the server.

**How execution is implemented.** `call_tool()` is a thin layer over the session, which is the MCP Python SDK's connection to the server:

```python
async def call_tool(
    self, tool_name: str, tool_input: dict
) -> types.CallToolResult | None:
    return await self.session().call_tool(tool_name, tool_input)
```

The input parameters in `tool_input` are a dict provided by Claude. The method forwards them with `tool_name` to the session's `call_tool()` method and returns the result, typed as `types.CallToolResult | None`.